`/context` in Claude Code shows how full the context window is. It is one of the first checks to run when answers seem lower in quality and no error has appeared. If the window is near capacity, there are two remedies: run `/compact` at a natural breakpoint in the work, or run `/clear` to start fresh.